**`rate_limits.five_hour` and `rate_limits.seven_day`**

`rate_limits.five_hour.used_percentage` and `rate_limits.seven_day.used_percentage` give the percentage of the 5-hour and 7-day rate limits consumed, on a scale from 0 to 100. They are part of the JSON that Claude Code sends on stdin to a status line script, the command behind the custom bar at the bottom of the interface. The matching `rate_limits.five_hour.resets_at` and `rate_limits.seven_day.resets_at` fields state when each window resets, expressed in Unix epoch seconds.